# Questions from Team and Enterprise users of the Claude Desktop Code tab

**Can we use computer use on our plan?**
Computer use, which lets Claude open apps and control the screen, is in public beta for Team and Enterprise on macOS (14 or later) and Windows. An Owner has to turn it on in **Organization settings > Capabilities**, and some organizations can't turn it on.

**What does each user do?**
Each person installs or updates Claude Desktop from claude.com/download and restarts it. In **Settings > Capabilities**, they turn on **Enable computer use** under **Computer use**. Windows needs nothing further. On macOS, the Accessibility and Screen Recording permissions must be granted too.

**Which app version is required?**
The minimum on these plans is v18.33141.0. A user whose update left them on a lower version should look for updates again later. Where a device policy disables auto-updates, the user asks the administrator for v18.33141.0 or later.

**One colleague's toggle is grayed out, and another has no toggle. Why?**
Both should verify the plan and platform requirements above, then update the app and restart it. On Enterprise, a custom role is another possible cause, and an Owner resolves it by giving that role access to computer use.

**Separately, can we stop Claude from putting other sessions on screen?**
Yes. Claude in a local session can open another session in split view, and this deny rule prevents that:

```json
{
  "permissions": {
    "deny": ["mcp__ccd_window__open_session_in"]
  }
}
```

A user can put it in `~/.claude/settings.json`, or the organization can put it in managed settings. In an organization that sets `allowManagedPermissionRulesOnly`, the administrator is the one to add it to managed settings.